**Q: Why does `/code-review` in Claude Code flag cleanup items and CLAUDE.md convention issues at medium effort? It didn't do that for me before on Sonnet 5.5.**

This came with Claude Code 2.1.290 on October 5, 2026. The release changed `/code-review` at medium effort to also report cleanup findings and CLAUDE.md conventions findings. The change applied to models without tuned review settings, a group that included Opus 5.5 and Sonnet 5.5. Two conditions matter, then: the review runs at medium effort, and the model has no tuned review settings. Your Sonnet 5.5 reviews at medium effort meet both.